`/alts-brief`, in Anthropic's Claude for Financial Advisors plugin, has Claude report commitment, called and unfunded amounts as three separate figures. The skill forbids deriving a "% funded" from them or reconciling them against each other, because they are reported independently, are not meant to tie, and dividing them can produce a figure over 100%. A paid-in percentage appears only when a platform reports one itself, with a citation. Where a position has two different value figures, the brief shows one and says which.